**Why a full item shows up in filtered `ant` output**

A script that filters a Claude API list or stream with the `ant` CLI may find a complete, unfiltered item among the trimmed ones, with no failure from the command. That happens when the GJSON path finds nothing to select in that particular item, and the CLI prints the whole item. It is how `--transform` handles a miss whenever it runs item by item over a list or a stream.